A setup script for a newsroom's fact-checking agent runs on every deploy. It should make a place for the agent's service logins the first time, and on later deploys see what already exists before making anything new.

Claude Managed Agents (beta) calls that place a vault: a store of credentials that Anthropic manages on the developer's behalf. Both operations the script needs use the path `/v1/vaults`, and the HTTP method decides the action. `GET /v1/vaults` (ListVaults) lists the vaults, and `POST /v1/vaults` (CreateVault) creates one. The script lists first and creates only if the newsroom's vault is absent.

```bash
curl https://api.anthropic.com/v1/vaults \
  -H "x-api-key: $ANTHROPIC_API_KEY" \
  -H "anthropic-version: 2026-10-21" \
  -H "anthropic-beta: managed-agents-2026-04-01"
```

In the Python and TypeScript SDKs the same calls are `client.beta.vaults.list` and `client.beta.vaults.create`.